**Q: I expected a prompt cache hit on a follow-up request and didn't get one. How can I find out why, short of diffing the payloads by eye?**

Ask the API for diagnostics. A Message Batch request's `params` accepts an optional `diagnostics` parameter that provides request-level diagnostics. Supply `previous_message_id` in it, pointing to the prior request that you want to compare against.

The response then includes `diagnostics.cache_miss_reason`, which explains any prompt-cache divergence from that prior request. The name `diagnostics` appears on both sides: you send `previous_message_id` in the request's `diagnostics` parameter, and you read `cache_miss_reason` from the `diagnostics` field of the response.